**Q: When would I pick Sonnet or Haiku in Claude Code? I have lots of small chores like renaming variables, plus some modest but real coding tasks.**

Split them by weight. Sonnet is fast, capable, and cost-efficient, and it suits lighter, well-scoped tasks, so your modest coding jobs fit there. Haiku is the fastest and cheapest option in Claude Code. It suits quick lookups, simple edits, high-volume scripted runs, and mechanical work such as renames, log lines, regex explanations, and boilerplate, which covers your variable renaming. For most coding beyond that, Opus is the recommended starting point. Since exact names, versions, and availability change over time, use `/model` to see and select what your account offers.